**Does a recovered case count as a pass?**

A runner repeats an entire failed case in a Claude API eval, and the second execution succeeds. By default the recorded grade remains a fail. Token usage from the first execution and from the second both enter the totals, and that holds even if the team chooses a different rule for selecting the grade. The default rule is called strict.